**How can I find out what fields a HubSpot object has, and can I add my own?**

HubSpot calls these fields properties, and the Properties API covers both jobs. The HubSpot plugin's API reference in anthropics/claude-tag-plugins documents these calls:

```
GET  /crm/v3/properties/{type}
GET  /crm/v3/properties/{type}/{name}
POST /crm/v3/properties/{type}
```

The first returns all properties for an object type. The second returns one property's full definition, including its `options[]`. The `POST` creates a custom property and takes this body, in which the question mark shows that `options` is optional:

```
{name, label, type, fieldType, groupName, options?}
```